**When a saved Opus or Sonnet advisor stops applying**

An Opus or Sonnet model saved as the one Claude consults for guidance goes unused by the main model once that main model is Fable. Claude Code requires the consulted model to rank no lower than the main model, and Fable versions hold the top three ranks. Fable 5.2 can therefore advise all three versions, Fable 5.1 can advise itself and Fable 5, and Fable 5 can advise Fable 5 but neither newer version. All of them require Fable access. This is the Fable pairing rule in Claude Code's deprecated advisor tool.